Wen, a computer science student, has written functions that start and authenticate a Zoom bot on Linux. She isn't sure what her program's entry point should do afterward so that the process stays alive.

The example in the Zoom plugin's Linux Meeting SDK guide uses a GLib main loop. Its `main()` calls the example's own `InitMeetingSDK()` and `AuthMeetingSDK()` functions, creates the loop, registers a timeout, and runs the loop:

```cpp
#include <glib.h>

GMainLoop* loop;

gboolean timeout_callback(gpointer data) {
    return TRUE;  // Keep running
}

int main(int argc, char* argv[]) {
    InitMeetingSDK();
    AuthMeetingSDK();

    loop = g_main_loop_new(NULL, FALSE);
    g_timeout_add(1000, timeout_callback, loop);
    g_main_loop_run(loop);

    return 0;
}
```

`g_main_loop_new(NULL, FALSE)` creates the loop, `g_timeout_add(1000, timeout_callback, loop)` adds the callback, and `g_main_loop_run(loop)` runs it. The callback returns `TRUE` to keep running.